# Annotated terminal session: an orphaned volume on Amazon EKS

An operator of self-hosted Claude Managed Agents deleted a session without archiving it. Deletion normally frees the session's `/workspace` volume within 20 minutes, provided the dispatcher (the component that manages sandbox pods) can reach the server and its environment key is accepted. Both conditions hold here, yet the volume remains. Because this cluster is EKS, the commands say `sandboxclaims` where GKE would say `sandboxes`.

**Search the dispatcher's log.**

```bash
kubectl -n cma logs deployment/cma-dispatcher --since=6m \
  | grep "could not check the claim's session" | grep "403 Forbidden"
```

Matching lines describe sessions that look deleted but still have a volume, and the ID follows `session_id`. They are written every 5 minutes, so a missing session calls for one more try after 5 minutes.

**Query by label when the log stays silent.**

```bash
kubectl -n cma get sandboxclaims -l anthropic.com/session-id=<session-id>
```

An empty result would mean that the volume is already gone. This time an object is listed, so the operator continues with that ID.

**Ask the server whether the session exists.** The server's port is forwarded and `ANTHROPIC_API_KEY` is set.

```bash
ant --base-url http://127.0.0.1:8400 beta:sessions retrieve --session-id <session-id>
```

Only `404 Not Found` with `Session not found` permits the last command. A printed session would mean that it was never deleted, and the work would end here.

**Delete the object that owns the volume.**

```bash
kubectl -n cma delete sandboxclaims -l anthropic.com/session-id=<session-id>
```

The session's files disappear with it, unless the storage class's reclaim policy is `Retain`.